The forecast function behind a beekeeping logbook can't run without a city, and it has to be text. The developer's plan was to ask Claude in prose to always mention one, then fish it out with pattern matching. A tool definition in the Claude Messages API states the requirement directly. Each entry in the request's `tools` array carries a `name`, a `description` of what the tool does, and an `input_schema` describing its arguments:

```json
{
  "name": "get_weather",
  "description": "Get the weather forecast for a city.",
  "input_schema": {
    "type": "object",
    "properties": { "city": { "type": "string" } },
    "required": ["city"]
  }
}
```

Under `properties`, `city` is declared as a string, and listing it in `required` makes it a required argument. When Claude calls `get_weather`, the argument arrives in the `input` object of a `tool_use` block. The definition is sent again in the follow-up request that returns the result.